**What host does the Windsor.ai e-commerce plugin for Claude connect to?**

It connects to `mcp.windsor.ai`. Windsor.ai for E-commerce, a plugin listed in the Claude marketplace, includes a connector named Windsor Ecommerce, and `mcp.windsor.ai` is the address given for that connector. Note the small difference in naming: the plugin is called Windsor.ai for E-commerce, while the connector inside it is called Windsor Ecommerce. The plugin as a whole reports on and updates Shopify, Amazon Seller Central, WooCommerce, BigCommerce, Klaviyo and Google Merchant Center through Windsor.ai.